**How to prepare a long tool loop with thinking on the Claude API**

These steps suit an agent that makes many tool calls for one user request, such as a research assistant on `claude-fable-5-2`. The calls and their results make up one assistant turn, which may take many requests and ends with Claude's full response.

1. **Set a target for the turn.** Use a task budget, which tells Claude what to aim for across the entire loop. `max_tokens` can't fill this role, since it covers one request at a time.

2. **Leave room in the context for reasoning.** Thinking blocks hold the reasoning Claude does before it responds. Those from earlier requests of the turn remain in the context on every model, so moving from Claude Fable 5.2 to Claude Haiku 5.5 doesn't remove them.

3. **Return the assistant message intact.** Include each `thinking` and `redacted_thinking` block in its original position, then add the tool result:

```json
[
  {
    "role": "assistant",
    "content": [
      { "type": "thinking", "thinking": "", "signature": "EqMBCkYICxIM..." },
      {
        "type": "tool_use",
        "id": "toolu_01CswdEQBMshySk6Y9DFKrfq",
        "name": "search_notes",
        "input": { "query": "battery suppliers" }
      }
    ]
  },
  {
    "role": "user",
    "content": [
      {
        "type": "tool_result",
        "tool_use_id": "toolu_01CswdEQBMshySk6Y9DFKrfq",
        "content": "3 notes found"
      }
    ]
  }
]
```

   The tool runner sends these blocks back for you.

4. **Account for prompt caching.** A thinking block goes into the cache with the tool results that follow it. In the messages above, the `thinking` block is cached with the `tool_result` reading "3 notes found".

5. **Hold the `thinking` setting steady.** Changing it between a call and its result raises no error, but cached messages miss, that request runs with thinking off, and the API can strip thinking blocks that would leave the turn invalid. Make the change after the turn ends.